**Faster loading over SSH, WSL and containers**

Pro and Max subscribers who have no mods installed and work in remote VS Code windows wait less for a long conversation to finish loading. The remote setups named are SSH, WSL and containers. This speed improvement to the VS Code extension appears in the anthropics/claude-code changelog under version 2.1.334 of Claude Code, Anthropic's agentic coding tool.